**Sizing a trial that compares proportions**

For an outcome measured as a success or response rate, the central assumption is a pair of proportions drawn from similar trials: P1 for control and P2 for treatment, with their absolute difference written as P2 − P1. Chi-square or Fisher's exact test is the stated analysis. Power is typically 80% and two-sided alpha typically 0.05, and the allocation ratio is given along with per-arm and total sample sizes. Claude follows this binary-endpoint template in protocol Section 9.2 of the clinical-trial-protocol skill from Anthropic's anthropics/life-sciences repository.